Go's module services and sites, such as `proxy.golang.org`, `goproxy.io` and `go.dev`, are treated specially in a Claude Managed Agents (beta) cloud environment with `limited` networking. They accept only some `GET` and `HEAD` requests from the sandbox. Adding them to `allowed_hosts`, the environment's list of reachable hosts, does not lift this restriction.